Long before building a Claude connector, a lab-equipment booking system put a fixed `idp_hint` value into its authorization URL. Now, even in a logged-out browser, the two choices in Claude's sign-up prompt lead to the same place. The engineer starts to suspect the code that reads the parameter.

The URL should be checked before the code. In sign-up from your connector, a beta feature of signing in with Claude, a dialog box offers **Continue with Claude** to people who add the connector. When the connector's authorization URL already has its own `idp_hint` value, Claude doesn't add `idp_hint=claude`, and both options in the dialog box work the same way.

The fix goes through Anthropic support: the engineer tells support that the authorization URL has its own `idp_hint` value.